A team building a meeting-notes assistant on Claude Managed Agents wants the agent's shell scripts to file summaries in Notion. Their first draft pastes the Notion key into the system prompt, where it persists in the session's event history. A vault, the Managed Agents credential store, has a credential type for this job, `environment_variable`:

```json
{
  "display_name": "Notion API key for sandbox",
  "auth": {
    "type": "environment_variable",
    "secret_name": "NOTION_API_KEY",
    "secret_value": "ntn_your-secret-here",
    "networking": {
      "type": "limited",
      "allowed_hosts": ["api.notion.com"]
    },
    "injection_location": { "header": true, "body": false }
  }
}
```

Inside `auth`, `secret_name` keys the credential and `secret_value` holds the real key. The sandbox sees only an opaque placeholder, which is swapped for the secret as the request leaves. The team adds the credential with `client.beta.vaults.credentials.create(...)` and passes the vault in `vault_ids` when creating the session. Self-hosted sandboxes don't support this credential type.